**Q: The Claude Code HIPAA example ships three empty allowlists, for MCP servers, plugin marketplaces and HTTP hooks. Empty means everything is blocked in all three, correct?**

Only for two of them. It's true that `allowedMcpServers`, `strictKnownMarketplaces` and `allowedHttpHookUrls` are all empty as shipped in the HIPAA settings example from the anthropics/claude-code repository. An empty `allowedMcpServers` list blocks everything, and so does an empty `strictKnownMarketplaces` list. The example's README describes `allowedHttpHookUrls` differently: it is one of the lists that merge across settings scopes.

Before deploying, fill each list with what your organization has reviewed. MCP servers go in `allowedMcpServers`, plugin marketplaces in `strictKnownMarketplaces`, and HTTP hook URLs in `allowedHttpHookUrls`.